Diego is the only engineer at a small nonprofit, with no colleague to read his code before he merges it. He wants a repeatable checklist he can hand to Claude Code.

The `/review` example in the plugin-dev plugin's command-development skill (anthropics/claude-plugins-official) is such a checklist. It is a slash command saved as `.claude/commands/review.md` with this frontmatter:

```markdown
---
description: Review code for quality and issues
allowed-tools: Read, Bash(git:*)
---
```

The body tells Claude to review the repository's code under three headings. Code quality covers readability and maintainability, consistent style and formatting, and appropriate abstraction levels. Potential issues are logic errors or bugs, unhandled edge cases and performance concerns. Best practices means correctly used design patterns, error handling and adequate documentation. It ends by asking for specific feedback with file and line references. Diego runs it by typing `/review`.